Someone who wants to find WCAG 2.2 accessibility problems in a web page, in HTML, or in a Word or PDF document can add a plugin to Claude for the job. The same tool lets that person see a score by POUR principle and standard, fix findings in code, run a screen reader simulation and get reports. These functions are described in the Claude marketplace listing for Accessfy Accessibility Checker – WCAG 2.2, whose site is accessfy.ai.